Going from 25 charts to somewhere between 26 and 35 in an initiating-coverage report means drawing on the optional set, numbered 19 through 27 plus 35. Every other number up to 34, meaning 01 through 18 and 28 through 34, belongs to a required chart, so the required numbering has a gap in the middle. Anthropic's initiating-coverage skill (equity-research plugin, financial-services repository) records this numbering in the chart index that Task 4, the chart generation task, writes to `chart_index.txt`.